**After I send `user.define_outcome` to a Claude Managed Agents session, how can my UI show that grading is under way?**

`user.define_outcome` starts a rubric-graded iterate loop, and in such outcome-oriented sessions the grader's progress is reported by three events:

- `span.outcome_evaluation_start`
- `span.outcome_evaluation_ongoing`
- `span.outcome_evaluation_end`

Show a "grading" indicator on the first, keep it up through the `_ongoing` event, and clear it on `_end`. These share the `span.*` namespace with `span.model_request_start` and `span.model_request_end`, which mark model inference starting and completing. Match on the fuller prefix `span.outcome_evaluation_` so that an ordinary model request does not switch your grading indicator on.